**Q: Bedrock shop, two offerings (one promptable, one not), both with EFS. One account for customers or two?**

One is enough. On Amazon Bedrock, a company offering Enterprise Frontier Safeguards (EFS) serves its end customers from a separate account, which takes the place of the external organization used in the general rule. Your promptable and non-promptable offerings can both run from that account.

Sharing the account doesn't merge the other rules. The promptable offering's traffic still must not go under a shared user profile. And because Amazon Bedrock is a cloud platform, ask your account team which requirements apply to the non-promptable offering before you create any user profiles.